Brand tokens in Anthropic's small-business plugin are the CSS custom properties that hold every color and font on its pages, for example:

```css
--accent: #0B6B5C;
```

When the business's brand is stored in the `## Business context` block (Website, Brand colors and Logo fields), its colors override the house tokens on every artifact automatically. Otherwise the house default applies. Component patterns stay the same in both cases. The `smb-onboard` skill captures the brand once, from a pasted website link or a plain-words description, and never asks for a hex code, color picker or upload.